The Claude Financial Data Analyst quickstart has two prerequisites. One is a Claude API key, which the app needs for its integration with Claude. The other is an installed copy of Node.js 20 or later. That version floor comes from the app's dependency on `@anthropic-ai/sdk` v1, the Anthropic TypeScript SDK, which requires it.